Owen, a construction project manager, needs a short meeting with his site leads this week. He would like to hand off the scheduling, but he once used a tool that fired off invitations before he had seen them, and he does not want a repeat.

Claude in Outlook, part of Claude for Microsoft 365, prepares the invite and leaves the final step to him. He types a plain request:

```
Find 30 minutes with the team before Thursday.
```

Claude drafts the invite with the attendees and then waits for Owen to click Send. That pause lets him read the draft over before it goes out. The request can also come at the end of a longer conversation that moved through Word, Excel or PowerPoint, since one conversation can carry context across the Microsoft 365 apps.